**Q: After the data-handling part, which operational pieces does Anthropic's clinical trial protocol skill still have Claude draft, and roughly how long is each?**

In the clinical-trial-protocol skill from Anthropic's life-sciences repository on GitHub, the Step 4 reference file, `04-protocol-operations.md`, assigns four parts of the protocol that follow 10.9 Data Handling and Record Keeping. Each comes with a target length:

- Section 10.10 Protocol Deviations: 30 lines
- Section 10.11 Publication and Data Sharing Policy: 40 lines
- Section 10.12 Conflict of Interest Policy: 30 lines
- Section 10.13 Additional Considerations: 20-40 lines

All four sit inside Section 10, Supporting Documentation and Operational Considerations, which has an overall target of 400 lines. Of these four, only 10.13 is given a range instead of a single figure.